**Customer traffic works, but our nightly health check, which isn't tied to any customer, fails with 403 `linked_billing_required`. Why only that job?**

That job bills no customer, which is the first cause to check for this code. In Claude Platform OAuth linked billing (beta), the error means that Anthropic has limited your organization to billing customers, so it can't pay for Claude API requests itself.

A request counts as billing a customer in either of two ways: it sets `bill_to: "user_profile"` in `billing_policy`, or it uses a customer's access token. Your health check does neither. With the first approach, also send the customer's user profile ID in the `anthropic-user-profile-id` header and the `user-profiles-billing-2026-10-01` beta header. Resending with `bill_to: "self"` doesn't work for an organization under this limit.